**Commit messages in the Commit step of Claude Code's workflow**

Commit is the last step of Claude Code's Explore, Plan, Code, and Commit workflow, and it includes producing the commit message. First a subagent code reviewer, which brings a fresh pair of eyes to the codebase, looks at the work. Claude can then be asked to generate a commit message written in the user's own style. From there the workflow repeats for the next feature.